An error is one possible result of changing content ahead of a thinking block, and losing the affected blocks is the other. On Claude models with preserved thinking, Claude Sonnet 5.6 for instance, a changed `system` prompt, `tools` or earlier message makes the resent reasoning fail the prefix check. You can have the Claude API answer with a 400 error, or have it drop the failing blocks, which avoids the error but comes with a cost. The control for this choice is `prefix_mismatch_behavior`.